Linked billing (beta) in Tines 3B, under which Anthropic bills a customer for Claude usage on that enterprise AI platform, allows two ways to pay: an existing Anthropic commitment, or pay as you go. Two limits apply. Some credits can't be used, and any subscription that Tines 3B charges is billed separately.